Web search and web fetch are capped at their basic tool versions on Claude deployments hosted on Azure in Microsoft Foundry. Those versions are `web_search_20250305` and `web_fetch_20250910`. With nothing newer supported, dynamic filtering, response inclusion and cache bypass are unavailable on such a deployment. A request that names a later version gets a `400 Bad Request` error by design. Deployments hosted on Anthropic do offer the later versions.